**Q: If I remember right, the fact-check report in Anthropic's research agent demo opens its body with a very short summary before going into detail. Is that correct?**

That's correct. Beneath the header with the claim, verdict and confidence, the FACT CHECK REPORT template of the `/fact-check` command in anthropics/claude-agent-sdk-demos has four sections, and the first is a 1-2 sentence summary of the finding:

```
SUMMARY:
[1-2 sentence summary of finding]

DETAILED ANALYSIS:
[Component-by-component breakdown]

KEY SOURCES:
[List of primary sources used]

IMPORTANT CONTEXT:
[Any context needed to fully understand]
```

DETAILED ANALYSIS then goes through the claim one component at a time, KEY SOURCES lists the primary sources used, and IMPORTANT CONTEXT closes the report with any context needed for full understanding.